**What `browserState` / `_browser_state` must return**

`browserState` (TypeScript) and `_browser_state` (Python) name the state report of a driver in the beta SDK browser toolset. The SDK calls it after each call that returns a result, and refused and failed calls count. The report lists every open tab. Its `state_changes` hold what changed since the last report:

- Opened tabs and download events
- One `BetaNavigationRefused` per navigation that the driver's request hook blocked
- One `BetaDialogDismissed` per native dialog that the driver dismissed